**Q: I assumed my own Claude Console API key would always work when my script calls the Claude API from a Claude Code cloud session. It's my key, after all. Is that wrong?**

It's wrong in some sessions. Starting the week of December 14, 2026, some Claude API calls that your code makes with another organization's credential fail in Anthropic-hosted Claude Code cloud sessions whose environment has **None** or **Limited** network access. Those are the two levels of the environment's **Network access** field that restrict outbound connections.

Your Claude Console API keys count as another organization's credential. A cloud session runs in your claude.ai organization, so a key from your Console organization falls under the block even though you own it.